Injected text discovered inside a tool definition cannot be left in place for the sake of continuity in live Claude conversations. The same is true of a secret, or of personal data that must be deleted, found in `tools` or `system`. The text is removed from running conversations as well as new ones, and every thinking block in the affected conversations goes with it. Losing that reasoning is the accepted cost, as deletion outranks preserved thinking.